Having just deployed new rules for Claude's safety review in Claude Code managed settings, a site reliability engineer wants to see whether his machine reads them. The machine runs Claude Desktop on 3P and also has the Claude Code CLI.

The rules are `autoMode` entries, which tune the Auto mode classifier that reviews Claude's actions and blocks those it judges risky. On a device that has the CLI, this terminal command checks that the CLI reads them:

```
claude auto-mode config
```

It lists his managed entries among the built-in rules, along with any from the user's `~/.claude/settings.json`. The output is not a complete picture of a desktop session, though. It doesn't list the entries that Claude Desktop adds to tasks and local Code sessions, so their absence from the list doesn't indicate a failed deployment.